**How to narrow the results of `anthropic_beta_bedrock_memory_stores`**

This procedure uses the Anthropic Terraform provider, which is in public beta and is installed by `terraform init` from the source address `anthropics/anthropic`. Its data source `anthropic_beta_bedrock_memory_stores` lists memory stores in the read-only `items` attribute. Because all of its arguments are optional, you add only those you need.

1. **Decide whose stores you want.** Set the Boolean `created_by_me` to true to get only the memory stores that the caller created. Its default is false.
2. **Decide whether archived stores belong.** They are left out unless you ask for them. The Boolean `include_archived` defaults to false, and true brings them into the results.
3. **Bound the creation time if needed.** Two String arguments do this. With `created_at_gte`, only stores created at or after the given time (inclusive) are returned. With `created_at_lte`, only stores created at or before the given time are returned.
4. **Cap the fetch.** The Number argument `max_items` is the maximum number of items to fetch. Leaving it unset or setting it to 0 fetches all items.

The block below applies steps 1, 2 and 4:

```hcl
data "anthropic_beta_bedrock_memory_stores" "mine" {
  created_by_me    = true
  include_archived = true
  max_items        = 20
}
```

Each returned item also carries a read-only Boolean named `created_by_me`. It is true when the caller that made the list request created that store, and false otherwise.